**I'm about to write some outputs on top of `anthropic_workspace_rate_limits`. What fields does each returned entry actually have?**

There are five, all read-only, on every entry in the `items` list of this Anthropic Terraform provider data source:

- `group` is the rate-limit group that the entry's limits apply to.
- `limits` holds the workspace's limiter values for that group.
- `models` is a list of the model names the limits apply to, and it is `null` unless the group type is `"model_group"`.
- `rate_limit_id` is the `id` of the organization's RateLimit entry that this entry applies to.
- `workspace_id` is the ID of the workspace that this entry applies to.

Both `group` and `limits` have nested attributes of their own, while `rate_limit_id` and `workspace_id` are plain Strings.